**Q:** Our Go codebase is built on `anthropic.MessageNewParams` throughout. Will adding Agent Skills, or keeping a code execution container between calls, force us over to the `Beta*` types?

**A:** No migration is needed. The `Container` field is on `anthropic.MessageNewParams` in the Anthropic Go SDK, and the request goes through `client.Messages.New`. The field is a union with two variants, and both are non-beta. `OfContainers` loads Agent Skills and can carry a container `ID` on later requests. `OfString` passes back a plain container id when no skills are involved.

```go
// with skills
anthropic.MessageCreateParamsContainerUnion{
    OfContainers: &anthropic.ContainerParams{Skills: skills},
}

// without skills
anthropic.MessageCreateParamsContainerUnion{OfString: anthropic.String(id)}
```

Skills need a code execution tool in `Tools`, and `CodeExecutionTool20260521Param` is also non-beta on `client.Messages.New`.